To save onboarding effort, an engineer at a restaurant-reservations service proposes that the token endpoint remember whichever issuer first shows up for an account and trust it from then on.

Workload authorization grants in Claude Managed Agents (beta, by request) call for a deliberate step instead. A grant is a JWT that identifies an agent, and its `iss` claim holds the customer issuer, an Anthropic URL that stands for the organization running the agents. The operator of the authorization server establishes trust once per customer:

1. Get the issuer URL from the restaurant group through a channel where its identity can be confirmed.
2. Check that the URL begins with `https://identity.anthropic.com/issuers/`.
3. Save the full URL with that customer's account, or accounts if it has several.

Incoming grants are then matched exactly against the stored URL.